**Covering `claude` commands in a terminal with Auto mode rules**

Claude Desktop on 3P passes its `autoModeRules` value to tasks and Code sessions, but a `claude` command launched in a terminal, or inside a session's shell, never receives it. To give that command your rules for the Auto mode safety classifier, deploy them per device as `autoMode` settings in Claude Code managed settings. Where both sources reach the same session, their lists are combined.